Wei, a data analyst on a custom role with Analytics view access, has to chart employee feedback about Claude in her own spreadsheet. She has started copying written answers off the screen one by one.

An export saves that work. Any Claude survey can be downloaded as a CSV file from Analytics > Surveys. The file holds one row per response, with the submission time, the user's email, their group, the surface where they responded (Cowork or chat), and one column per question. Multi-select answers are separated by semicolons, so Wei splits those cells on `;` before counting options. Since each row includes an email address, the exported answers identify who wrote them.

Surveys are in beta for Claude Enterprise plans, and organizations using customer-managed encryption keys (CMEK) can't use them during the beta.